**One slow turn in an otherwise quick conversation**

A planning assistant on the Claude API answers several turns quickly and then stalls on the turn where it begins returning itineraries under a changed schema. Two delays can overlap there. The changed schema has to compile before use, and the conversation's prompt cache has been invalidated. Both trace back to a single action, which is switching the structured outputs format partway through the conversation. Keeping one stable format across the turns avoids triggering either delay.